`iss`, `aud`, `exp`, `iat`, `typ` and `token_use` are values that an MCP server or gateway checks, beyond the signature, on an agent identity token from self-hosted Claude Managed Agents. All of these conditions must hold for it to accept a request:

- `iss` equals your issuer URL.
- `aud` equals the receiver's own audience.
- `exp` lies in the future.
- `iat` does not lie in the future.
- `typ`, in the token's header, is `agent+jwt`.
- `token_use` is `agent`.